The procedure to stop offering zero data retention (ZDR) to an end customer has two steps whose order is fixed. It applies to a platform on the Claude API whose customers (end customers) applied to Anthropic for ZDR. Step one is to tell the end customer. Step two, taken only afterward, is to route that end customer's requests to the platform's workspace with 30-day retention.